**`AnthropicClient client = new();` under OpenTelemetry tracing (C#)**

`AnthropicClient client = new();` creates a default Claude API client in the Anthropic C# SDK, and that plain form is enough for the SDK's spans to reach an OpenTelemetry tracer provider (the object that collects spans). Timing is the condition: the provider has to be registered ahead of the first call that should be traced.

```csharp
using var tracerProvider = Sdk.CreateTracerProviderBuilder()
    .AddSource("com.anthropic.sdk.csharp*")
    .AddConsoleExporter()
    .Build();

AnthropicClient client = new();
```